An investigation of a Claude Managed Agents (beta) session can move from overview to conversation to detail on one screen. You zoom in on activity over time, pick a thread's lane in a multiagent session or a mark for a single event, read the conversation, and then consult a resizable panel whose tabs are Session, Events, Tools, Resources, and Threads. These pieces are the timeline minimap, the transcript, and the Inspector, which together form the Claude Console session viewer for Developers and Admins.